Server-side fallback is a beta feature of the Claude API that moves the retry of a refused request onto the API. When a safety classifier refuses the request, the API runs it again on another model, and the caller receives one response. A request opts in through the `fallbacks` field on `beta/messages/create`, sent with a beta such as `server-side-fallback-2026-07-01`. Sending the beta header without `fallbacks` has no effect. The feature is in beta on the Claude API and on Claude Models on Google Cloud (Anthropic managed).